**Q: I work on investment reporting. I believe the Claude Skills Cookbook has an example that takes a CSV all the way through to a slide deck and PDF. Correct?**

Correct. That workflow is in Notebook 2 of Anthropic's Claude Skills Cookbook, titled "Financial Applications" and found at `notebooks/02_skills_financial_applications.ipynb` in the `skills/` folder of anthropics/claude-cookbooks. It covers cross-format workflows that run CSV → Excel → PowerPoint → PDF. The same notebook addresses your field directly with portfolio analysis and investment reporting, and it shows how to build financial dashboards with charts and pivot tables. It also includes token optimization strategies. Skills are the packages of instructions, executable code and resources that Claude loads to produce these documents.